Rejecting a blank or whitespace-only search string is handled with a custom validator in the Python MCP Server Implementation Guide of the mcp-builder skill (`anthropics/skills`). When stripping the value leaves nothing, the method raises `ValueError("Query cannot be empty or whitespace only")`; otherwise it hands back `v.strip()`. The method is attached to the Pydantic field `query` by placing `@field_validator('query')` on top of `@classmethod`, and it is named `validate_query`:

```python
@field_validator('query')
@classmethod
def validate_query(cls, v: str) -> str:
```